**Where do I sign up for a new Claude Team organization?**

My manager asked me to get our group onto Claude's Team plan. None of us has an account yet, and I'm not sure where to begin.

Open claude.ai/login and type in your work email address. Claude then shows onboarding prompts; follow them and choose the Team plan. As the account creator, you need a business address, since public domains like @gmail.com, @yahoo.com and @hotmail.com aren't accepted for that role, and the plan needs two or more members. If it turns out you already have a Free, Pro or Max account on your work email, sign in and upgrade at claude.ai/upgrade instead.